**Could you trace, file by file, what gets read when someone asks a BigQuery Agent Skill about revenue?**

Take a Skill directory laid out like this:

```
bigquery-skill/
  SKILL.md          (overview, points to reference files)
  reference/
    finance.md      (revenue metrics)
    sales.md        (pipeline data)
    product.md      (usage analytics)
```

For a revenue question, Claude first reads `SKILL.md`, the overview. There it finds the pointer to `reference/finance.md`, and it calls bash to read just that file. Two files are read in total. `sales.md` and `product.md` remain on the filesystem and consume zero context tokens until a task needs them. Loading only what each task requires is called progressive disclosure, and the filesystem-based design of Agent Skills makes it possible.